**Q: What stops root-cause-capa from drafting the 8D?**

Two conditions, and nothing else. In Anthropic's Claude for Manufacturing plugin, the skill blocks the 8D, the corrective action report with sections D1 to D8, when either of these holds for the nonconformance report (NCR):

- It has no cited requirement, meaning `requirement_cited` is null with `requirement_not_locatable` true.
- Its `approval_state` is not approved.

A block does not end the investigation. The skill tells Claude to state which condition blocked the 8D and still produce the ranked candidate causes and the evidence appendix as a draft. The same NCR is meant to give the same outcome on every run.